Margaret advises small retailers on software, and a client who sells pet supplies on TikTok Shop has asked her how much ground one Claude add-on really covers. She wants a count and an outline before she recommends anything.

The plugin in question is AfterShip Channels for TikTok Shop, and its Claude marketplace page lists 24 tools, the named functions that the plugin provides. They span ten areas, shown here with an example of each:

- account checks: `check-billing-plan`
- stores: `get-ecommerce-stores`
- products: `get-products`
- listings: `get-product-listings`
- orders: `get-orders`
- shop performance: `get-tiktok-shop-performance`
- affiliate setup: `enable-affiliate-store`
- creators: `search-creators`
- samples: `get-samples`
- outreach: `get-outreach`

Margaret can therefore tell her client that the 24 tools reach from the selling side of a TikTok Shop business to the affiliate side.